# Questions and answers: tuning `EnvironmentWorker`

`EnvironmentWorker` is the helper in the Python, TypeScript and Go SDKs that serves a `self_hosted` environment in Claude Managed Agents (beta) by polling for sessions and running their tools.

**How many tool calls run at once?** One per session by default. Raise `max_concurrent_calls` (TypeScript: `maxConcurrentCalls`; Go: `MaxConcurrentCalls`) to allow more. Calls belonging to different session threads then run side by side, which requires tools that are safe to call concurrently. Removing the limit takes `None` in Python, `null` in TypeScript and `-1` in Go.

**I raised it, so why is one thread still sequential?** A single thread's calls run one at a time even with a higher value. Sessions with async tools are the exception. In them, only calls to the same built-in tool wait for each other, and `write` and `edit` are treated as one tool.

**How long does the worker stay with a quiet session?** `max_idle` (TypeScript: `maxIdleMs`; Go: `MaxIdle`) sets the wait before it finishes with the session, 60 seconds by default. Idle time with a `requires_action` stop reason is excluded. Five minutes is `300` in Python, `300_000` in TypeScript and `anthropic.Ptr(5 * time.Minute)` in Go.

**Is this limit disabled with the same values?** Only in Python, where `None` works for both. TypeScript turns the idle limit off with `0`, and Go with `new(time.Duration)`.

**Do memory stores sync every 15 seconds?** Fifteen seconds is the default shortest gap between syncs, set by `memory_sync_interval` (TypeScript: `memorySyncIntervalMs`; Go: `MemorySyncInterval`). The check happens after each call to a tool running in your sandbox and is not timer-based.

**What governs locally deleted memory files?** `memory_sync_deletions` (TypeScript: `memorySyncDeletions`; Go: `MemorySyncDeletions`) controls whether the deletion also reaches the store.